**What fields do I get in a tool use block from the Claude API?**

A ToolUse block is the part of Claude's assistant message that tells your code which tool to call, and it includes four things:

- An ID for tracking the tool call.
- The name of the function to call, such as "get_current_datetime".
- The input parameters, formatted as a dictionary.
- The type designation "tool_use".

The type "tool_use" marks the block as a tool request among the blocks in the message's `content` list. The name and the input dictionary tell you what function to run and with which parameters, while the ID lets you keep track of that particular call.